To report "All 42 tests passed." to a Claude Managed Agents session, a client doesn't pass a bare string. It wraps the text in a block, puts the block in a `content` array, and identifies the call by giving the `agent.custom_tool_use` event's ID in `custom_tool_use_id`. Confirmation events use the shorter `tool_use_id`, so the two names shouldn't be swapped. Adding the `type` completes a `user.custom_tool_result` event, sent here with the TypeScript SDK:

```typescript
await client.beta.sessions.events.send(session.id, {
  events: [
    {
      type: "user.custom_tool_result",
      custom_tool_use_id: event.id,
      content: [{ type: "text", text: "All 42 tests passed." }],
    },
  ],
});
```